A contractor named Tomasz is wiring an HR tool to the Claude API so that staff get placed in the right team space. His first draft packs everything into one JSON payload: the person, the role and the ID of the destination.

The destination belongs in the URL. Create Workspace Member, the Claude API endpoint that adds a user to a Workspace, reads the target from `workspace_id`, a string path parameter holding the ID of the Workspace. The body carries only `user_id` and `workspace_role`. Tomasz moves the ID into the path:

```bash
WORKSPACE_ID=wrkspc_01AbCdEfGhJkLmNpQrStUvWx
curl https://api.anthropic.com/v1/organizations/workspaces/$WORKSPACE_ID/members \
    -H 'Content-Type: application/json' \
    -H "Authorization: Bearer $ANTHROPIC_API_KEY" \
    -d '{"user_id": "user_01WxYzAbCdEfGhJkMnPqRsTu", "workspace_role": "workspace_user"}'
```

The value `workspace_id` does show up again in JSON, but in the response, as a field of the returned `WorkspaceMember` object.